A cookbook editor checks recipes for mismatched quantities with a few cURL commands that she runs from her own desktop. The secret in those commands came from a colleague's old note, and it's linked to no account. She has been asked to stop using it and assumes that she needs another secret to paste in.

Her commands use a legacy workspace key, a Developer API key that acts as no one and keeps working after the people who set it up have left. For code that you run on your own computer, Claude Platform's replacement is CLI sign-in, a method that doesn't use an API key.

A cURL request that uses CLI sign-in sends this header:

```
Authorization: Bearer $(ant auth print-credentials --access-token)
```

Once her commands use it, she disables the workspace key on the API keys page in the Claude Console, confirms that requests still succeed, and then deletes it.